# Porting an EFS provisioning job from Go to PHP

Suppose a Go job creates Claude Platform workspaces through the Admin API for customers who hold their own Enterprise Frontier Safeguards (EFS) bucket, and the team is rewriting it in PHP. The request means the same thing in both languages, but the SDK field names differ.

| API field | Go SDK | PHP SDK | Value |
| --- | --- | --- | --- |
| `user_profile_id` | `UserProfileID` | `userProfileID` | The customer's user profile ID |
| `safeguards_storage` | `SafeguardsStorage` | `safeguardsStorage` | The customer's registered bucket |
| `transcripts_storage` | `TranscriptsStorage` | `transcriptsStorage` | The same bucket again |
| `external_key_id` | `ExternalKeyID` | `externalKeyID` | The customer's key, if one was registered |

PHP keeps the capital `ID` suffix that Go uses and lowercases the first letter. Java snippets are a poor model for the two ID fields, because Java writes `userProfileId` and `externalKeyId`, although its `safeguardsStorage` and `transcriptsStorage` match PHP. C# shares all four names with Go.

Four behaviors have to survive the rewrite:

1. The job authenticates with a credential that can attach storage. The credential used for customer onboarding calls is a different one.
2. Both storage fields receive the one bucket registered for that customer. That bucket is tied to the platform's Anthropic organization from its first successful attach.
3. The key field is set only when a customer key was registered, and it is left out otherwise.
4. A `baa_confirmation_required` response ends the automated path. The job should report it so that an Organization Admin creates the workspace in the Claude Console, which is the other supported way to create one.

During the beta, the platform talks to its Anthropic account team before attaching a customer's bucket or registering their key, because the attach can affect whether Transcripts and Safety Cases arrive in the organization's buckets, including its own.